# Choosing routing targets around Claude Opus 5.5 and Claude Sonnet 5.5

A router that moves one conversation between Claude models keeps the earlier reasoning only when the destination reads the `thinking` blocks of the model that wrote them. Otherwise the Claude API drops the blocks for that request with the reason `model_binding_mismatch` and returns 200. The pairings below hold on every platform that offers both models.

| Model | Reads thinking from | Does not read | Other models that read its blocks |
|---|---|---|---|
| Claude Opus 5.5 | Claude Opus 5; earlier Opus, Sonnet and Haiku models; Claude Sonnet 5.5; Claude Haiku 5.5 | Claude Fable and Claude Mythos models | Only Claude Fable 5.1, Claude Mythos 5.1, Claude Fable 5.2, Claude Mythos 5.2, Claude Opus 5.6, Claude Sonnet 5.6 |
| Claude Sonnet 5.5 | Claude Sonnet 5, Claude Opus 4.8, Claude Haiku 4.5 and earlier models; Claude Haiku 5.5 | Claude Opus 5, Claude Opus 5.5, any Claude Fable or Claude Mythos model | Only Claude Opus 5.5, Claude Fable 5.2, Claude Mythos 5.2, Claude Opus 5.6, Claude Sonnet 5.6 |

**Escalating from Claude Sonnet 5.5.** Claude Opus 5.5 keeps the reasoning. Claude Fable 5.1 is absent from the reader list, so that route drops it, while Claude Fable 5.2 preserves it.

**Escalating from Claude Opus 5.5.** Claude Fable 5.1 works. The reverse does not: going from Claude Fable 5.1 to Claude Opus 5.5 is a downgrade with dropped blocks.

**Handing easy turns to Claude Sonnet 5.5.** Blocks written by an Opus 5-series, Fable or Mythos model are dropped on those turns. The link between Claude Sonnet 5.5 and Claude Opus 5.5 therefore runs one way only, from Sonnet up to Opus.

**Falling back from Claude Sonnet 5.5.** A server-side fallback to Claude Sonnet 5 succeeds, but Claude Sonnet 5 answers without the Claude Sonnet 5.5 reasoning.